**Desktop Share or Camera Share: A Comparison for Zoom Video SDK Apps on Windows**

Two kinds of share can reach an app built on the Zoom Video SDK for Windows. The screen share subscription guide in the Zoom plugin's video-sdk skill (anthropics/knowledge-work-plugins) tells them apart by the value that `IZoomVideoSDKShareAction::getShareType()` returns, and it recommends a different aspect setting for each.

| | Desktop or window share | Camera share |
|---|---|---|
| Value from `getShareType()` | `ZoomVideoSDKShareType_Normal` | `ZoomVideoSDKShareType_Camera` |
| What is shared | A desktop or a window | A second camera |
| Recommended aspect | `ZoomVideoSDKVideoAspect_Original` | `ZoomVideoSDKVideoAspect_PanAndScan` |
| Rendering result | Letterbox, no crop, all content shown | Fills the window, may crop edges |

The aspect is passed to `subscribeWithView` along with the window handle that should display the share. For a screen share the guide's aim is to show all content, so Original is the choice. For a camera share the aim is to fill the window, and PanAndScan does that at the possible cost of the edges.

One rule is the same for both types. The canvas that `subscribeWithView` is called on must come from the `IZoomVideoSDKShareAction*` handed to the `onUserShareStatusChanged` callback, never from the user object:

```cpp
// CORRECT
void onUserShareStatusChanged(..., IZoomVideoSDKShareAction* pShareAction) {
    pShareAction->getShareCanvas()->subscribeWithView(...);
}

// WRONG
user->GetShareCanvas()->subscribeWithView(...);
```

The guide calls this its key takeaway, and it names `user->GetShareCanvas()` as the cause when a share is not visible. The same share action object therefore supplies both the type that decides the aspect and the canvas that receives the subscription.